**Q: copilot-kit-ag-ui quickstart: where is the agent defined, and how does the server find its ID?**

A: Two files in this anthropics/claude-quickstarts project describe the Claude Managed Agents resources, written for the `ant apply` command of the `ant` CLI. `agents/financial-assistant.md` defines the agent: its frontmatter is the configuration and its prose is the system prompt. `environments/financial-assistant.yaml` defines the container.

The lookup happens in `loadAgentIds()` in `server/src/resources.ts`. It reads the agent, including its version, and the environment from `claude-lock.json`. When that lockfile is absent, it uses three environment variables instead: `ANTHROPIC_ENVIRONMENT_ID`, `ANTHROPIC_AGENT_ID` and `ANTHROPIC_AGENT_VERSION`.